**The MCP tunnel releases page**

The MCP tunnel releases page supplies the chart version and the three digests for a Claude Enterprise tunnel install. The digests cover the Helm chart, `tunnel-gateway`, and `tunnel-client`, and each starts with `sha256:`. These values must not be taken from the registry, because older signed releases also pass the signature check. If the signing identity changes, the page gives the new value for cosign's `--certificate-identity-regexp`. Images built for a forward proxy on a different release have to be built again on the release being verified.